# Decision guide: changing a Slack channel that Claude Tag works in

Claude Tag keeps data on Anthropic's side for each channel: session transcripts, memory notes, routines (scheduled and run-once tasks), and a scope holding the channel's settings. Four Slack actions treat that data differently.

| Goal | Action in Slack | Claude-side data | Claude responds? |
| :- | :- | :- | :- |
| Take Claude out, keep the channel | `/remove @Claude` | Kept | No |
| Shelve the channel | Archive it | Kept | Not while archived |
| Narrow the audience | Make the public channel private | Kept | Yes |
| End the channel | Delete it | Deleted, with exceptions | Not applicable |

**Choose `/remove @Claude`** for a reversible break. Memory, routines, and past sessions remain, and re-adding Claude resumes them. The channel's routines go on firing in the meantime but can't post there.

**Choose archiving** if the channel may return. Unarchiving restores use of its memory, routines, and sessions. If your organization has a retention period, sessions inactive longer than that period can still be deleted.

**Choose private** knowing that Claude archives the channel's earlier sessions and that the channel's notes stay with the channel. Workspace notes saved while it was public remain shared.

**Choose deletion** when the channel's record should go too. It removes the channel's sessions and transcripts, including ones archived earlier, its channel memory, and its scope along with the routines and artifacts belonging to it. Workspace notes Claude saved from a public channel aren't tied to the channel, so they stay until you delete them or disconnect the workspace. Anything created under the workspace scope stays on the same terms.